A contractor's nightly import script crashes with a missing-key error when it tries to read Slack usage from a client's Claude Enterprise analytics. She had handled empty values, yet the keys are not in the JSON at all.

Her script calls Get Activity Summaries, `GET /v1/organizations/analytics/summaries`, with a `read:analytics` API key. On deployments that do not offer Claude Tag reporting, the response omits `claude_tag_daily_active_user_count`, `claude_tag_weekly_active_user_count` and `claude_tag_monthly_active_user_count` entirely. These fields, which count Slack users active in Claude Tag, are typed as optional number or null.

Absence differs from null. A null value occurs on a day with no measured value, when Claude Tag data cannot be read, or when the request is scoped to an RBAC (role-based access control) group. The fix is to test whether each key exists before reading it, then handle null as a separate case.